A junior equity analyst has finished the company research, the financial model, the valuation and the charts for a stock her team is starting to cover. She wonders whether the last step will hand her an outline to flesh out or something complete.

In Anthropic's financial-services GitHub repository, the equity-research plugin includes the initiating-coverage skill, and its Task 5 (Report Assembly) workflow ends with a reminder to Claude: "This is not a draft. This is not a summary. This is not an outline. This is the **FINAL PUBLICATION-READY REPORT**." The deliverable is a DOCX equity research report built from the outputs of Tasks 1 to 4.

Publication-ready describes the target for completeness. The repository's README still says that outputs are analyst work product staged for sign-off by a qualified professional, and that nothing in the repository is investment advice.